An expense-tracking app reads photographed receipts. Its developer has been cramming notes such as "held-out set, store 14, see photo 3" into each test prompt so that reviewers have context, which clutters the eval report.

The hillclimb state schema (v2), used for hillclimb eval reports, gives each `Example` (one eval row) optional fields for all three notes. `split` takes `"train"`, `"val"` or `"test"`. `meta` is an object for arbitrary sidecar data. `attachments`, an `Attachment[]`, lists input artifacts, which render above the first user turn in the transcript view.

```json
{
  "id": "receipt-03",
  "prompt": "Extract the total.",
  "split": "test",
  "meta": { "store": 14 },
  "attachments": [{ "kind": "image", "ref": "inputs/receipt-03.png" }],
  "results": { "baseline": [] }
}
```

A reviewer opening this row's transcript sees the receipt photo first and the request below it.